`secret_store.region`, `secret_store.project` and `secret_store.vault_url` each belong to one cloud secret manager on a self-hosted Claude Managed Agents server, and each is required there.

- `secret_store.region` (`CMA_SECRET_STORE__REGION`) is the AWS Region that holds the secrets, for `aws_secrets_manager` only.
- `secret_store.project` (`CMA_SECRET_STORE__PROJECT`) is the ID of the Google Cloud project that holds them, for `gcp_secret_manager` only.
- `secret_store.vault_url` (`CMA_SECRET_STORE__VAULT_URL`) is the key vault's URL, such as `https://my-vault.vault.azure.net`, for `azure_key_vault` only.

The manager itself is chosen with `secret_store.type`.